From about 10 emails per closed deal to about six: that is the drop Carl Johnson of Anthropic reported for one inside sales rep, Ojas, in an article published on September 30, 2026. The figure describes a single rep's experience and was offered as an example of reps receiving more informed leads. Those leads came from Anthropic's buying agent, a Claude-powered assistant that talks with inbound buyers about pricing, security and data before any hand-off, and that was built on Claude Managed Agents (beta).